`message.Content` holds the complete response at the end of the accumulation pattern in the Claude API Go SDK. Reaching that point takes five steps in order: open the stream with `client.Messages.NewStreaming(ctx, params)`, defer `stream.Close()`, declare an empty `anthropic.Message{}`, accumulate each event while checking its error, and check `stream.Err()` once the loop ends.

```go
stream := client.Messages.NewStreaming(ctx, params)
defer stream.Close()
message := anthropic.Message{}
for stream.Next() {
    if err := message.Accumulate(stream.Current()); err != nil { log.Fatal(err) }
}
if err := stream.Err(); err != nil { log.Fatal(err) }
// the full response is now in message.Content
```